Months ago, Wei deployed Claude to the Windows workstations of a manufacturer's engineering group using the standard package. He has now decided to move those machines to the offline package, and his draft plan is a single overnight job that swaps one for the other. The engineers have used the app daily since the pilot.

The product is Claude Desktop on third-party (3P), which is standard Claude Desktop plus a managed configuration that activates third-party inference mode. On Windows, administrators should back up user data before they replace the standard package with the offline package. Wei's plan therefore needs two stages, in this order:

1. Back up user data, following the guide for backing up user data.
2. Replace the standard package with the offline package, following the guide for that replacement.

Afterward, he can check a workstation with **Help → Troubleshooting → Generate Diagnostic Report**, then **Export to file**.